Tomasz, a commercial lawyer at a software company, is asked by his chief financial officer how the termination terms differ across the company's reseller agreements. There are a dozen of them, and the answer depends on setting them side by side.

A question like this spans many contracts, and the Chamelio connector has a route for it. Chamelio is a platform for in-house legal teams with its own AI legal agent, and the connector lets Claude delegate multi-contract questions and comparisons to that Chamelio agent. Tomasz can describe the comparison to Claude, and Claude can hand it to the agent. The connector's tools include `ask_chamelio_agent` and `follow_up_with_chamelio_agent`. For a single agreement, the connector also lets Claude search by name and read that contract's extracted fields, summary and attributes.